A small game studio has set up a new workspace in its Claude API organization, and Tomasz, the build engineer, needs to make a service account a member of it. He should use Create Service Account Workspace Member, which sends a POST to the workspace's `service_accounts` path:

```
POST /v1/organizations/workspaces/{workspace_id}/service_accounts
```

Only the workspace ID appears in this path. The same path with GET lists the workspace's service account members, so the POST method is what selects the create operation. For authentication, Tomasz needs an OAuth access token with the `org:admin` scope, issued either through `ant auth login --scope org:admin` or through a workload identity federation rule. An Admin API key is not accepted for this request.